Our logs reported "bad tool JSON" over and over, but the real cause turned out to be an invalid API key. How should this handler have been written?

More narrowly. When a tool uses `eager_input_streaming: true`, the Claude SDKs raise an error for input that they cannot parse at all (in Python, `ValueError` from the stream iterator), and wrapping the stream to catch it is correct. The handler should catch only that error, though. The SDK's typed API errors, such as `AuthenticationError` and `RateLimitError`, must be rethrown so that an authentication or rate-limit failure is not mistaken for bad JSON. Also cap the number of retries for the parse error itself. The same rules hold in TypeScript and around a tool runner (beta) loop.